# Questions and answers about leaving a Claude Pro, Max, or Ultra plan

**I bought usage credits. Do I get that money back when I cancel?**

No. Cancelling the subscription does not refund usage credits you purchased. Your account keeps the balance, but you need an active paid plan to spend it.

**Someone gave me my plan as a gift. What does cancelling do?**

You hold on to the gifted plan until the end date of the gift. Your account moves to the Free plan after that.

**I cancelled a gifted plan and then resubscribed before it ran out. What changes?**

The gift's end date stays where it was. The paid plan you had before receiving the gift, however, won't start up again.

**Will my banks be unlinked from Personal Finance in Claude automatically?**

They won't. Linked banks remain linked until you unlink them yourself, and Personal Finance can't be opened after your paid plan ends. Anyone who doesn't intend to return should unlink their banks while the plan is still running.

**I subscribed on my phone and have since deleted the app. Can I still cancel?**

Yes, through the store's instructions. A subscriber who signed up in Claude for Android can follow the Play Store resource "Cancel, pause, or change a subscription on Google Play." For a subscription started in Claude for iOS, the App Store resource to follow is "If you want to cancel a subscription from Apple."